A developer running a podcast-notes agent worries that a new server version, started from a different folder, will miss months of stored data. Docker Compose upgrades of self-hosted Claude Managed Agents include a script for this. `keep-names.sh` records the database and volume names in `.env` so that the new stack finds the existing data.

With the old stack running, go to its Compose directory, the one holding its `docker-compose.yml`, and run:

```bash
releases="<directory>"
tar -xzf "$releases/<archive>.tar.gz" -C "$releases" &&
sh "$releases/<archive>/compose/keep-names.sh" && cp .env compose.config.yaml "$releases/<archive>/compose/"
```

Replace `<directory>` with the full path of the permanent directory that holds the new archive, and `<archive>` with the file name without `.tar.gz`. The commands extract the release, record the names, and copy `.env` and `compose.config.yaml` to the new Compose directory. If one fails, resolve the error before editing the new files.